Kubernetes isn't the only place to run an MCP tunnel for Claude Enterprise. A team with a Linux host can deploy the tunnel there and then test a tool call as part of the same setup. When the Linux install replaces a research preview tunnel marked "This is a beta tunnel", its files stay in their own directory next to the old install. The setup path for a Linux host is Docker Compose.